An appointment-reminder tool for veterinary clinics gets a new Google service account every time a clinic joins. To avoid editing anything per clinic, its developer drafted one catch-all entry: the first few digits of an account ID followed by an asterisk.

In Anthropic's Workload Identity Federation (WIF), that draft is a federation rule whose `subject_prefix` ends in `*`, and for Google tokens it is dangerous. The `sub` claim in a Google-signed identity token is the service account's numeric unique ID. That number is opaque and has no stable prefix, so leading digits do not mark out one company's accounts. The wildcard matches arbitrary service accounts across every Google Cloud project, and any of them could exchange its token for a federated Anthropic token that calls the Claude API.

The developer should drop `subject_prefix` altogether and match an account's full numeric ID exactly in `claims.sub`.